A string, an anonymous object, an array of strings and a boolean all have to fit in one dictionary when C# code spells out a plain schema for Claude's structured outputs (JSON replies bound to a schema). They are the values for `["type"]`, `["properties"]`, `["required"]` and `["additionalProperties"]`, in that order. Because the `Schema` of `JsonOutputFormat` in the Claude C# SDK stores `JsonElement` values, each one is first converted with `JsonSerializer.SerializeToElement(...)` from `System.Text.Json`.

```csharp
["required"] = JsonSerializer.SerializeToElement(new[] { "name", "demo_requested" }),
["additionalProperties"] = JsonSerializer.SerializeToElement(false),
```